# Worked example: one requirement, from diff to remediation plan

This example follows a single requirement through the reg-gap-analysis skill of the AI Governance plugin in Anthropic's claude-for-legal repository. Step 3 has Claude complete these fields for each requirement:

```markdown
### [Requirement #N]: [short name]

**Regulation says:** [requirement, quoted or paraphrased]

**Gap:** [None | Partial | Full]

**Effort to close:** [Policy update only | Process change | Product/system change |
New assessment required | Vendor renegotiation | Registration / filing]

**Risk of non-compliance:** [penalty range, enforcement likelihood, reputational]
```

Two further fields sit in the full template. "We currently" states what the plugin's CLAUDE.md, the AI policy, the use case registry or assessment practice shows. The what's-missing field applies to Partial or Full gaps. Writing "more documentation" there falls short; the skill's model answer is "no human review step is documented for [use case category]". Claude then picks the effort label from the six listed.

After prioritization, Step 5 places the gap in a plan. The plan begins with a work-product header that varies by role, followed by the effective date, the date enforcement begins if different, and whether the regulation applies to the company as Builder, Deployer or Both. A gap being fixed becomes a row of gap, fix, owner, due date and status, under either Must-do before enforcement or Should-do. The remaining two sections are Already compliant and Accepted gaps.

Suppose the effective date is uncertain. A lawyer-role user sees it inline with a `[verify]` tag, which marks a citation needing checking. If the Role under `## Who's using this` in CLAUDE.md is Non-lawyer, the text instead reads "effective date: confirm with counsel", and the item moves to a closing list of uncertain points, since such a reader may take a tagged date as settled.